Tomás, a freelance backend developer, has been using Claude Code for months through a Claude Console pay-as-you-go (PAYG) account. He just bought a Max subscription and wants his terminal sessions to draw on that plan instead.

Because he is already signed in through Console PAYG, he opens Claude Code and runs this command:

```
/login
```

That lets him switch over to his subscription plan.

A newcomer to Claude Code follows three steps instead. First, the person needs an active Pro, Max, or Ultra subscription. Second, they install Claude Code. Third, when Claude Code asks them to sign in during setup or on first use, they enter the same credentials they use for Claude. Logging in with those credentials links the Pro, Max, or Ultra subscription to Claude Code.